**Q: I'm a new IP paralegal, so bear with me. If counsel decides to just ignore a cease-and-desist letter, my understanding is that the ip-legal plugin still wants paperwork done, including a legal hold. Is that right?**

Yes. The `/ip-legal:cease-desist` skill in Anthropic's claude-for-legal repository treats complying and ignoring the same way at the handoff step of receive mode. It tells Claude to do three things: log the decision in the matter history, issue or confirm the legal hold, and close the triage record. The triage memo even labels the ignore option "Ignore + preserve." These steps follow from the memo's recommendation together with the user's confirmation, so the decision to comply or ignore is confirmed before it is logged and the record closed.